Before approving a new support platform, Tomás, a finance director at a cosmetics brand, wants to know whether established companies rely on the vendor and roughly how much business passes through its customers.

Richpanel's listing in the Claude marketplace, titled Richpanel AI, gives figures for both. According to Richpanel, more than 3,000 brands run customer support on its helpdesk. The named examples are Ridge, Jones Road, Shinesty, Lashify, Lomi, Pela, Aeons and Kimberly-Clark. Richpanel also states that its customers together generate over $14 billion in revenue a year. That number is the combined annual revenue of the brands using Richpanel, and it is not Richpanel's own revenue. Tomás adds the brand count, the eight named customers and the $14 billion figure to his approval memo, attributing each to Richpanel.